**Q: I've worked with OAuth for years but never met a "tolerance range." What does Zoom mean by it in error 4740, and which tokens are affected?**

Zoom OAuth error 4740 reads "The token ID is out of the token tolerance range." The error reference in the Zoom plugin, a partner-built Claude plugin for Zoom integrations, explains that it means the maximum number of times a refresh token is allowed to be used has been surpassed.

Tolerance errors happen with version 7 tokens. Version 8 and later tokens do not use the tolerance mechanism. When 4740 appears, the guidance is to contact Zoom for assistance with reconfiguring the tolerance range.